**Async tools: supported by the Messages API, not by the tool runner**

On Claude Platform, async tools are a Messages API feature that allows Claude to carry on with other work while a slow tool is still executing. The tool runner, the beta helper in Anthropic's SDKs that automates the cycle of tool calls and tool results, has no support for them. Under the runner, Claude gets each tool's result before it moves on, however long the tool takes. An application that wants async tools has to drop the runner and implement the agentic loop in its own code.